Claude Code Setup, an Anthropic plugin in the anthropics/claude-plugins-official repository, provides a skill that Claude uses to scan a codebase. After the scan, Claude recommends the top 1-2 automations in each category. The plugin defines five categories: MCP servers (external integrations), skills (packaged expertise), hooks (automatic actions), subagents (specialized reviewers) and slash commands (quick workflows).